**Q: Can Claude Desktop attach a file to a Gmail message or drop it into Drive? What about OneDrive?**

Yes to Gmail and Google Drive, if your administrator has enabled uploads. Claude Desktop v20.10192.0 (2026-12-29) changed the setting `mcpFileUploadsEnabled` in third-party (3P) deployments. Where it was `true`, Claude could also attach files to Gmail messages and save files to Google Drive.

OneDrive and SharePoint had an extra condition. Claude could save to them if your organization hosted the Microsoft 365 connector itself. When Drive saves work and OneDrive saves don't, ask your administrator whether the Microsoft 365 connector is one that your organization hosts.